Kofi looks after a translation agent that runs unattended on a server. It failed twice last week, and his application log showed nothing useful about either failure. He wants the error-stream text collected alongside his other logs.

The TypeScript Agent SDK provides the `stderr` option for this. It is a callback with the type `(data: string) => void`, and it receives stderr output as a string. The option is undefined by default, so he has to supply the function himself. It returns nothing, and what happens to the text is up to his code: print it, append it to a file, or pass it to a logger.

```typescript
import { query } from "@anthropic-ai/claude-agent-sdk";

query({
  prompt: "Translate the release notes",
  options: {
    stderr: (data) => console.error("[agent stderr]", data),
  },
});
```